At harvest, a grain cooperative's app answers questions like "what was the average moisture per elevator last week?" The developer's workaround is to trim columns from the delivery log until it seems small enough to paste into every prompt.

Claude Platform has another route for tabular data, in two steps:

1. Upload the CSV through the Files API instead of writing its rows into the prompt.
2. Give the model the code execution tool, version `code_execution_20260120`, to work with that file.

Anthropic compared this file approach with in-context data on Claude Sonnet 5 and Claude Opus 5 on August 19, 2026, using 25 aggregate questions over a 1,862-row CSV. Those runs had thinking disabled, a 4,000-token output cap, and no prompt caching. Pasting did poorly there: with the rows in context, Claude Sonnet 5 answered only about 7 of the 25 correctly.